**When the last Agent SDK result misses background subagent spend**

Spend by background subagents after the final turn can be absent from the last result of a Claude Agent SDK `query()` call. This can happen when Claude Code, which waits for subagents that are still running at that point, stops them before they finish, such as at the wait cap. The affected fields are `total_cost_usd`, `duration_api_ms`, and `modelUsage` in TypeScript or `model_usage` in Python. Subagents that complete during the wait have their work counted in all three. This behavior belongs to single message input mode.